All a school's summer-reading tool needs from Claude is a list of `Book` objects, so its Java developer declares a local `List<Book>` variable inside a method and hopes the JSON shape can be worked out from it. That doesn't yield a valid schema.

Structured outputs make Claude's response follow a JSON schema, and the Claude Java SDK derives that schema from your classes. Java keeps generic type information for fields in the class's metadata, but generic type erasure applies in other scopes. A valid schema cannot be derived from a local variable of type `List<Book>`, while a field of that same type works:

```java
static class Book {
    public String title;
}

static class BookList {
    public List<Book> books;
}
```

Pass the wrapper class with `.outputConfig(BookList.class)`, and the schema is derived from the `BookList.books` field.